# Fill in the blanks: inspecting tool results in TypeScript

The TypeScript SDK's tool runner (beta) executes tools when Claude asks for them. Complete the loop below so that a failed tool ends the run. The runner was created with `client.beta.messages.toolRunner` and model `claude-opus-5-6`.

```typescript
for await (const message of runner) {
  const toolResultMessage =
    message.stop_reason === /* A */ ? await /* B */ : null;

  if (toolResultMessage && typeof toolResultMessage.content !== /* C */) {
    for (const block of toolResultMessage.content) {
      if (block.type === /* D */ && block.is_error) {
        throw new Error(`Tool failed: ${JSON.stringify(block.content)}`);
      }
    }
  }
  console.log(message.content);
}
```

## Answers

- **A** is `"tool_use"`. For any other stop reason the variable is `null`.
- **B** is `runner.generateToolResponse()`, which gives you the tool results before Claude receives them.
- **C** is `"string"`. The loop iterates only when the content isn't a plain string.
- **D** is `"tool_result"`. The code tests the block type together with `is_error`.

## Follow-up questions

**How do you record the failure and keep going?** Swap the `throw` for `console.error`. The loop continues and Claude deals with the error.

**Which other SDKs have a method like B?** Python has `runner.generate_tool_call_response()`. The C# runner exposes no hook for looking at a result before it's sent. To control the error there, throw `BetaToolError` from the tool body. The runner converts it to a `tool_result` marked `is_error: true` with your content.

**How do you see request and response detail while testing this loop?** Run `export ANTHROPIC_LOG=info`, or `export ANTHROPIC_LOG=debug` when you need more verbose output. TypeScript, Python, and Java read this variable. Go, Ruby, C#, and PHP ignore it.